**Five connection styles compared: the playground skill's code map template**

The playground skill in Anthropic's Playground plugin (claude-plugins-official repository) includes a code map template for interactive architecture diagrams. The diagram lives in an `<svg>` element whose nodes and paths are generated dynamically. A node is a rounded rectangle with a title and a subtitle giving the file path. A connection is a curved bezier path ending in an arrow marker, and its appearance depends on its type.

The template says to define 3-5 connection types, each visually distinct, and lists these five:

| Type | Color | Line | Relationship shown |
|---|---|---|---|
| `data-flow` | Blue (#3b82f6) | Solid | Request/response, data passing |
| `tool-call` | Green (#10b981) | Dashed (6,3) | Function calls, API invocations |
| `event` | Red (#ef4444) | Short dash (4,4) | Async events, pub/sub |
| `skill-invoke` | Orange (#f97316) | Long dash (8,4) | Plugin/skill activation |
| `dependency` | Gray (#6b7280) | Dotted | Import/require relationships |

Every type differs from the others in both color and line pattern. Only `data-flow` is solid and only `dependency` is dotted. The remaining three are dashed and are separated by their dash values: (4,4) for `event`, (6,3) for `tool-call` and (8,4) for `skill-invoke`.

Arrowheads are drawn with SVG `<marker>` elements. The template's example is a small polygon with `orient="auto"`, filled with the same blue as `data-flow`:

```html
<marker id="arrowhead-blue" markerWidth="8" markerHeight="6" refX="7" refY="3" orient="auto">
  <polygon points="0 0, 8 3, 0 6" fill="#3b82f6"/>
</marker>
```